**`podPidsLimit` for Claude Code self-hosted runners**

`podPidsLimit` is the kubelet configuration setting that controls `pids.max`, the file that holds a cgroup's process limit, when Claude Code self-hosted runners run on Kubernetes. Runners are the processes that execute Claude Code cloud sessions inside your network, through self-hosted environments (public beta on Team and Enterprise plans). Set the value in the kubelet configuration of the nodes that run runners, because a Pod spec can't set it. Threads count toward the limit along with processes, and the containers of one Pod share it.